A request to Claude Opus 5.6 that sets neither thinking nor effort still gets adaptive thinking, at `medium` effort. Adding `thinking` with the type `"adaptive"` (the field is `Thinking` in C# and Go) leaves adaptive thinking on just the same. To get less thinking, pick `low`; for more, pick `high`, `xhigh` or `max`. The chosen level goes in `output_config.effort`, as this Python example shows with `thinking` left out:

```python
client.messages.create(
    model="claude-opus-5-6",
    max_tokens=16000,
    output_config={"effort": "xhigh"},
    messages=[{"role": "user", "content": "..."}],
)
```